A nonprofit's admin who is responsible for the organization's Claude settings can get written answers to data-handling questions, along with a one-page AI use policy, from a webinar that Anthropic makes available on demand. That webinar is aimed specifically at the person holding this admin role, and its title is "Claude for Nonprofits: An Admin's Guide to Data Handling and AI Policy."